# Decision guide: does the NVIDIA BioNeMo Agent Toolkit match your work?

A researcher browsing the Claude plugin marketplace on claude.com can check the NVIDIA BioNeMo Agent Toolkit against three questions.

**Is the work biomolecular research?**
That is the field the plugin is listed for. It is a collection of NVIDIA BioNeMo skills, 40 in total, and its marketplace description ties them to biomolecular research. A project in an unrelated field falls outside the stated purpose.

**Does the task fall in one of the areas the skills cover?**
Match the task to the areas that the listing names.

| If the task is to... | The listed area is... |
|---|---|
| estimate the three-dimensional shape of a biomolecule | structure prediction |
| estimate how two molecules bind | docking |
| work with genomes | genomics |
| train an existing model further, or run a model to get outputs | model fine-tuning and inference |
| model a system's behavior computationally | simulation |
| check a workflow | workflow validation |

The left column uses the general meaning of each term, and the right column uses the listing's exact words. A project that needs both a predicted structure and a docking step touches two of the areas that this one plugin names.

**Does it matter who built it?**
The maker shown on the marketplace entry is NVIDIA BioNeMo. The same entry marks the NVIDIA BioNeMo Agent Toolkit as "Anthropic verified". A team recording where its tools come from would note NVIDIA BioNeMo as the maker, the Claude plugin marketplace as the place where the plugin is listed, and "Anthropic verified" as the label on the listing.